**Progress updates and Claude Code's timer**

A progress update, formally a progress notification, is a short message in which an MCP tool reports how far along it is. In Claude Code, each one sends the idle timeout timer back to zero. That timer starts when Claude calls the tool, and the call ends if it reaches the limit. A tool that keeps the updates coming therefore has time to finish. The Claude app behaves differently, since it limits a call's total time.